Only 2 years of balance sheet appear in a 10-K, against 3 years of income statement and cash flow figures. Since a three-statement model needs at least 3 years of all three statements, the missing balance sheet year has to come from the previous year's 10-K, and 10-Q filings can add quarterly detail if it is needed. This is Step 6, "Historical Data Requirements", of the SEC Filings Data Extraction Reference in the 3-statement-model skill of Anthropic's anthropics/financial-services repository.